Noor teaches an evening class on personal finance and wants to show a spreadsheet agent in action. She was planning to spend Sunday typing made-up expenses and paychecks into blank files so that the agent would have something to work on.

Sample material is already included with the Excel demo agent, a Claude Agent SDK demo in the `excel-demo/agent` folder of the anthropics/claude-agent-sdk-demos repository. The folder holds three files for her topic:

- `budget_tracker_template.py`, a Python template for budget tracking
- `Budget_Tracker.csv`, sample budget data
- `Income_Tracker.csv`, sample income data

Noor can use the two CSV files for the spending side and the earning side of her lesson. Students who read Python can open `budget_tracker_template.py` to see the budget tracking template.